**What can I look up in Dragonboat through its Claude plugin? Is there one general search or several?**

There are several. The Dragonboat plugin for Claude exposes nine search tools, each named for what it searches:

```
search_capabilities
search_customer_requests
search_metadata
search_objectives
search_portfolio_history
search_portfolio_items
search_solution_requests
search_timeframes
search_user_views
```

By name, they cover capabilities, customer requests, metadata, objectives, portfolio history, portfolio items, solution requests, timeframes and user views. Portfolio items and portfolio history each have their own tool, as do customer requests and solution requests. Search is the largest group of tools in the plugin's Claude marketplace listing.